**Finding token usage for each user**

How many tokens did each user in an organization consume on Claude between two dates? The Claude platform's beta organization Analytics API answers that with a report of per-user token usage across a date range, requested like this:

```
GET /v1/organizations/analytics/user_usage_report
```

Anthropic's API reference tags the endpoint [Legacy]. The operation behind the `user_usage_report` path is called Get Per-User Token Usage.